Interactive fiction needs an undo, so a storytelling app lets readers rewrite an earlier message and carry on from the latest scene. The backend swaps the edited text into the saved history, keeps everything else, including the model's earlier reasoning, and resends it all to Claude Fable 5.2 (`claude-fable-5-2`).

This design runs into preserved thinking. Claude Fable 5.2 always uses adaptive thinking, deciding for itself how much to think, and thinking blocks hold that reasoning in the conversation. Editing earlier turns invalidates thinking blocks.

The developer therefore can't treat the rewritten history as though its thinking blocks were still valid. Turning thinking off is no escape either, because Claude Fable 5.2 doesn't allow it. Where valid thinking blocks matter, the app should leave past turns untouched, for example by adding the reader's correction as a new message.